**When AI examples come from offices instead of classrooms**

An instructional coach has been adapting general AI tutorials for her teachers by hand. Every example involves sales emails or meeting notes, so she spends evenings rewriting them into school scenarios.

The Claude Academy course AI Fluency for K-12 Educators is a closer match for her audience. Teach For America, Anthropic's partner on the course, played a central role in shaping it. The organization contributed real classroom examples, and it applied pedagogical expertise, meaning knowledge of teaching methods, to ensure that the material reflects how educators actually teach and learn.

Instead of converting business tutorials, the coach can point her teachers to this course and tell them that an education organization supplied its classroom examples.